**Rubric patched mid-run. Are my earlier hill-climbing scores still usable?**

Not until you check. Changing a rubric partway through hill-climbing a Claude-powered app on an eval carries three follow-up steps:

1. Re-grade everything: every variant, from its stored outputs.
2. Quantify the shift. Before overwriting, compare old and new grades to see how many cases moved and whether the variant ranking changed.
3. Decide whether the rounds already run still stand, together with the user the tuning is for.

If the previous best version is still best and its lead over baseline held, keep going. If the ranking flipped or the lead collapsed to noise, those rounds were tuned to the wrong signal. Show the before/after table and propose restarting the loop from baseline.